**Apply got refused on a grant, then on the key. Is rerunning enough?**

Clear the cause of each refusal first, then apply again. In the Terraform setup for Google Cloud customer-owned storage, part of Enterprise Frontier Safeguards (beta), these two refusals have separate fixes:

- When Google Cloud refuses a grant to an Anthropic account or to Cloud Storage, allow the accounts, and rerun the apply.
- When an organization policy refuses the key or the bucket, check your other policies, and rerun the apply.

A brand-new project is a further case: if Google Cloud refuses a grant or the bucket there, wait 10 minutes and apply again.